**Weak and Strong Resolutions Compared**

Anthropic's claude-for-legal repository includes a corporate-legal plugin whose `/written-consent` skill drafts unanimous written consents, the documents by which a board or committee acts without meeting. The body of its template moves from "WHEREAS" recitals, one or two sentences on the facts and the reason the board must act, to a "NOW, THEREFORE, BE IT RESOLVED" clause for the action itself, followed by implementing "RESOLVED FURTHER" clauses. A consent with several actions repeats that block for each. The skill's drafting notes say how to fill those clauses well.

| Drafting point | Weak version | What the skill asks for |
|---|---|---|
| Describing the action | "Approved the transaction" | "Approved the Asset Purchase Agreement dated [date] between [Buyer] and [Company], substantially in the form attached hereto as Exhibit A" |
| Granting authority for a specific thing | A reference to "officers" | The name of the specific officer who needs that authority |
| Approving a document | The document is mentioned but not attached | The document is attached as an exhibit and the resolution refers to it |
| Lead-in wording | A mix of "RESOLVED, THAT", "BE IT RESOLVED" and "RESOLVED" | The one form that the precedent or seed documents use, matched exactly |

The skill gives a practical reason for precision: vague resolutions create problems in due diligence. On exhibits it adds that "The consent is only as useful as its specificity."

The last row concerns consistency with the company's own records. Precedent here means a prior consent found in the company's repository, and seed documents are sample consents supplied for format. Whichever one Claude is working from sets the wording, and the format is not to change partway through a consent.